Orchestration patterns and path names come from different places in the rest-api skill of the Zoom plugin for Claude. For patterns of orchestration, the skill has an `examples/` directory, but its files are not meant to be the canonical record of path names. For discovering Zoom Auto Dialer API endpoints and seeing the full inventory, the plugin directs developers to its Auto Dialer reference file, `references/auto-dialer.md`.